**Postmortem: the pass rate that came from second attempts**

This illustrative postmortem concerns a Claude-powered ticket router that was tuned by hill-climbing: run a fixed eval, read the failures, change the app, run the eval again.

*What happened.* Over several rounds the reported pass rate rose and the reported cost stayed flat. The team then found that the eval runner re-ran every failed case and wrote only the final attempt to the results. First-attempt failures had vanished from the score, and the tokens spent on them had vanished from the cost.

*Why it mattered.* The loop had been improving an artifact of the harness. A hill-climb on a broken measurement is worse than no hill-climb, because it ends with victory declared and nothing real shipped.

*What was missed.* The `/claude-api hillclimb` flow asks two questions about retries before the loop begins. Does the runner retry failed cases? If it does, which attempt's grade, transcript and usage land in the results? Nobody on the team had asked either one.

*Corrective actions.*

1. Score strictly per attempt. A case that passes only on a retry counts as a failure. The app's owner may decide otherwise, but strict scoring is the default.
2. Count every retry attempt in the cost figures so that none is silently absorbed.
3. Prove that the eval is trustworthy, and not just runnable, before spending another round.
4. Run the full eval audit as well as the checks that must pass before round 1. Each of those checks targets a failure that has silently wrecked a run, but together they are only a subset of the audit checklist and do not stand in for the rest of it.